Nothing happens when you try to stop a Claude Managed Agents (beta) child thread that is already idle with `budget_reached` or `end_turn`; the request has no effect. Trying the same on a thread that has terminated fails with status 400 instead. Both outcomes apply to the `user.interrupt` event, which names its target thread in `session_thread_id`.